**Q: My Claude API app tags support tickets with a one-word category and answers questions about yesterday's outages. Thinking hasn't helped much with either. Did I misconfigure it?**

Probably not, because both jobs fall where thinking has little to offer. Thinking is the reasoning Claude does before it answers, and it helps most when an answer depends on steps, as in math, coding, analysis, and agent work.

A one-word category is a short label. Labels and lookups gain little from thinking, and Claude thinks only a little about them. The outage questions hit a different limit: thinking adds no facts that Claude lacks. If Claude doesn't have the details of yesterday's outage, reasoning longer won't produce them.